The send-mode gate of `/ip-legal:cease-desist`, a skill in the ip-legal plugin of Anthropic's claude-for-legal repository, is the check that runs before any final draft of a cease-and-desist letter is written to disk. The skill says the gate runs every time. It provides no `--skip-gate` flag, and it adds that even if such a flag existed, the skill would log the skip in the draft file.